The synthesize-research skill belongs to the product-management plugin in Anthropic's GitHub repository anthropics/knowledge-work-plugins. Its job is to synthesize user research from interviews, surveys and feedback into structured insights and recommendations. The skill is invoked as a slash command, and its argument hint is `<research topic or question>`:

```
/synthesize-research $ARGUMENTS
```

Here `$ARGUMENTS` stands for the research topic or question that the user supplies.